# Decision Guide: Does the Legistry Connector Fit the Task?

Legistry appears in the Claude marketplace as a connector for the formation, bookkeeping and annual financial statements of GmbH and UG companies in Germany. Its headline jobs are looking up bookings and receipts, writing invoices, and preparing filings for the tax office (Finanzamt) and trade office (Gewerbeamt). The questions below match common needs against what the listing claims.

**Do you need to inspect the books?** This fits. Claude can view accounts, Kontoblätter (account sheets), item lists, open items, bank accounts and payments.

**Do you need payments entered?** This fits when they come from a bank statement, since Claude records payments from statements.

**Do you need money sent?** This does not fit. The listing states: "Legistry führt keine Überweisungen aus." In English, Legistry carries out no transfers. A payment is only ever recorded as a booking from a bank statement.

**Do you need to find or tidy paperwork?** This fits. Receipts, contracts and Bescheide (official notices) can be searched, read and named.

**Do you need a draft?** This fits for the types listed: employment contracts, loan contracts, management contracts and shareholder resolutions.

**Do you have tax office work?** Three tasks are covered: filling out the tax registration questionnaire (Fragebogen zur steuerlichen Erfassung, with the tool `create_steuerliche_erfassung`), viewing ELSTER processes, and preparing messages to the tax office.

**Do you need to look something up?** The research function searches the commercial register (Handelsregister), tax offices, notaries, banks, countries and domains. One of the listed tools is `check_domain_availability`.